# Claude use cases compared across four financial sectors

Anthropic's guide "Claude for the financial industry" observes that the work financial services teams tend to bring to Claude first shares three traits. It is output-heavy (spreadsheets, presentations, documents), it follows a standard shape, and a senior person reviews it before it ships. Claude might, for example, take on the drafting so that reviewers can focus on work that requires judgment. The guide's sector lists are illustrative rather than exhaustive.

| Sector | Benefit Anthropic describes | Use cases listed |
|---|---|---|
| Investment banking and private equity | Claude speeds up drafting, saving analysts hours and reducing deal cycle times | Pitch book drafting; comps tables and valuations support; CIM / teaser creation; LBO model build and analysis |
| Retail and commercial banking | Claude can reduce underwriting turnaround times and improve coverage ratios | Branch P&L reporting; branch policy and procedure lookup for frontline staff; deal origination pitches |
| Wealth and asset management | Claude handles document production so portfolio managers can spend time on judgment calls; it can enable higher AUM per advisor, reduced reporting time and lower recon error rates | Portfolio reporting and investment committee memos; LBO model build and review; performance decks; month-end close and reconciliation support |
| Insurance | Claude can improve accuracy, from filing accuracy to effective tax rates and recon error rates | Actuarial workbook review; regulatory filing slides prep; scenario and liability modeling |

LBO (leveraged buyout) models appear under two sectors, paired with analysis in investment banking and private equity and with review in wealth and asset management. Lower recon (reconciliation) error rates are likewise cited for both wealth management and insurance. The guide describes insurance work as a mix of structured data and unstructured documents, much of it in regulated filings.